`Ctrl+X`, pressed twice in Claude Code's agent view, deletes a background session. Agent view is the research-preview screen opened with `claude agents`, and its keyboard shortcuts may change. In v2.1.216 the double press began deleting the session even when the attempt to stop it fails; a failed stop previously cancelled the pending delete. The same release kept a deleted session whose worker process had died from reappearing on the next refresh.